`AlreadyExists` is the error that `kubectl` reports when you create the namespace for a Claude Enterprise MCP tunnel and a removed install already used it. Run this check:

```bash
kubectl -n mcp-tunnel get secrets
```

The error is harmless only if no Secret of the old install predates your connect token step, because setup keeps a certificate authority (CA) that it finds there. If one is listed, switch to another install name, store the connect token again, and delete any `tunnel-connect` Secret that you just created in the old namespace.